A width of 12240 and a height of 15840 give a US Letter page when measured in DXA, a unit in which 1440 makes 1 inch. Those numbers go into `page: { size: { width: 12240, height: 15840 } }`; without them the document comes out as A4. To turn the page sideways, the portrait values stay as they are and one setting is added, since the library performs the swap itself:

```js
orientation: PageOrientation.LANDSCAPE
```

Both points appear among the docx-js (`docx` on npm) gotchas in Anthropic's docx skill for Claude.